Dozens of teachers in Sunita's US K-12 district signed up for Claude on their own with district email addresses, long before IT created a shared organization. Sunita, the admin, wants them under one roof and needs to tell them what to expect.

In a Claude for Teachers organization, she clicks "Migrate accounts" using the district's domains, after confirming there are enough seats. That starts a 30-day window. Every existing Claude account on the domain is notified, including individual Claude for Teachers accounts. Each holder chooses to bring what they can, start fresh, or do nothing. Not everything can move.

Ignoring the notice has a serious result. An account that does nothing closes at the deadline and will be deleted, along with its data, per Anthropic's data retention practices. Sunita should ask teachers to export and download their data before the deadline.